**Q: I figured `messages` in the Claude API was just my prompt as a string, or maybe an array of strings. Why do the examples have curly braces in there?**

The braces are there because `messages` is a list of objects. In a `messages.create` call, every entry carries a `role` and a `content`. The role is either `user` or `assistant`, and the list is laid out much like a conversation you would have with Claude elsewhere.

A single-turn request in TypeScript still uses the list and the object:

```typescript
messages: [{
  role: "user",
  content: "Hello, Claude",
}],
```

Your prompt text goes into `content`, and `role: "user"` marks it as your side of the conversation. The `assistant` role marks Claude's side.